Zoom Apps, also called the Apps SDK, is the option to use for a web app that runs inside the Zoom client, according to the Zoom Apps SDK skill of the partner-built Zoom plugin in Anthropic's knowledge-work-plugins repository. The skill lists five things that fall under it: the in-meeting panel, the main client, webinar contexts, the Layers API (immersive / camera mode) and collaborate mode (shared state).